The `thinking-binding-controls-2026-08-01` beta header has to accompany any Claude API request that sends `thinking.block_binding`, the field used to handle thinking blocks bound to a different conversation. Leaving the header out yields a 400 `invalid_request_error` whose message finishes with:

```text
block_binding: Extra inputs are not permitted
```

The remedies are to add the header, turn thinking on, or remove the field. Claude Sonnet 5.5 and Claude Haiku 5.5 carry one more condition: `block_binding` works on them only with `thinking: {"type": "adaptive"}`.